**Getting checkpoint UUIDs into the response stream (Claude Agent SDK)**

To rewind files, your code needs a restore point, which is the UUID of the user message that started a turn. When `message.uuid` turns out missing or `undefined`, the stream isn't delivering those IDs, and the cause is an unset `replay-user-messages` option. Add it alongside the file checkpointing setting. In Python:

```python
ClaudeAgentOptions(
    enable_file_checkpointing=True,
    extra_args={"replay-user-messages": None},
)
```

In TypeScript, the `query()` options include:

```typescript
enableFileCheckpointing: true,
extraArgs: { "replay-user-messages": null }
```

The captured UUID is then passed to `rewind_files()` in Python or `rewindFiles()` in TypeScript.